Claude's support for multiple Google accounts lets one user connect more than one Gmail, Google Calendar, or Google Drive account at the same time. With several accounts connected, Claude can search all of the user's inboxes, or find a time that works across their calendars, within a single chat. The feature is in beta and is offered on the Free, Pro, and Max plans.